`ephemeral` is the `type` written inside a `cache_control` object, the marker that Claude Messages API requests use for prompt caching. The basic value has only that key, and a second key, `ttl` (time to live), set to `"1h"` gives the cache a 1-hour TTL. The two forms are:

```json
"cache_control": {"type": "ephemeral"}
```

```json
"cache_control": {"type": "ephemeral", "ttl": "1h"}
```